**Lookup by Tool: Sales, Product-Management, Marketing and Enterprise-Search**

A team can approach Anthropic's plugins in anthropics/knowledge-work-plugins from the tools it already uses. A connector is the link between Claude and such a tool. This lookup covers four of the plugins.

- **sales** researches prospects, preps for calls, reviews pipeline, drafts outreach and builds competitive battlecards.
- **product-management** writes specs, plans roadmaps, synthesizes user research, keeps stakeholders updated and tracks the competitive landscape.
- **marketing** drafts content, plans campaigns, enforces brand voice, briefs on competitors and reports on performance across channels.
- **enterprise-search** finds anything across email, chat, docs and wikis, using one query across all of a company's tools.

| Tool | Which of the four connect to it |
|---|---|
| Slack, Notion | all four |
| Jira | sales, product-management, enterprise-search |
| HubSpot | sales, marketing |
| Fireflies | sales, product-management |
| Microsoft 365 | sales, enterprise-search |
| Figma, Amplitude | product-management, marketing |
| Asana | product-management, enterprise-search |
| Close, Clay, ZoomInfo | sales |
| Linear, Monday, ClickUp, Pendo, Intercom | product-management |
| Canva, Ahrefs, SimilarWeb, Klaviyo | marketing |
| Guru | enterprise-search |

Counted by plugin, product-management lists twelve connectors, sales and marketing list nine each, and enterprise-search lists six. Marketing is the only one of the four without a Jira connector, and neither marketing nor product-management lists Microsoft 365.